"User A can never read user B's data" is an example of an invariant, a rule that should never be broken, and a dedicated round of testing focuses on rules like it and sets off extra manual reviews. Alongside that, static application security testing (SAST) tools run in combination with agentic scans and post straight onto pull requests. Both measures belong to the test (CI) stage at Anthropic, as Deputy CISO Jason Clinton described it in July 2026.